The User OAuth and Device Flow timeline in the Zoom plugin's oauth skill (Anthropic's knowledge-work-plugins repository) begins when the user authorizes and the app receives an access token and a refresh token. Each time the 1-hour access token expires, a refresh request returns both a new access token and a new refresh token. The cycle ends when the refresh token expires, commonly after about 90 days, at which point the user must re-authorize by restarting the OAuth flow.